`OTEL_EXPORTER_OTLP_CERTIFICATE`, `OTEL_EXPORTER_OTLP_CLIENT_CERTIFICATE`, and `OTEL_EXPORTER_OTLP_CLIENT_KEY` are not used when Claude Code exports OpenTelemetry data to a collector set in the Enterprise Admin Console. This holds even over gRPC. For a collector behind a private certificate authority (CA), set `NODE_EXTRA_CA_CERTS` instead. For a client certificate, set `CLAUDE_CODE_CLIENT_CERT` and `CLAUDE_CODE_CLIENT_KEY`.